**I just installed the Apollo plugin for Claude Code. What am I supposed to type after the sequence-load command?**

Give it two things: who you want to target and the name of the Apollo.io outreach sequence they should go into. The `sequence-load` skill is user-invocable, so you run it directly as a slash command. Two of its sample commands:

```
/apollo:sequence-load add 20 VP Sales at SaaS companies to my "Q1 Outbound" sequence
/apollo:sequence-load SDR managers at fintech startups → Cold Outreach v2
```

If you don't remember what your sequences are called, run this instead. It skips the input parsing and shows all available sequences:

```
/apollo:sequence-load list sequences
```